**Finding the problem machine in an OEE report**

Spotting the one machine causing trouble is usually the entire point of looking at OEE, and an average across a five-machine cell conceals it. The figure should be computed per asset or per line, with the report saying which level it shows. Plants also differ in vocabulary, calling a grouping a cell, a line or a work center, and the report should match the term in the `## Plant context` block. Both instructions come from the OEE reference of Claude for Manufacturing's `daily-production-report` skill.